A backend developer at a travel booking firm wrote a parser that treats the response as a bare list of workspaces. It breaks as soon as he points it at the Claude API call that shows which workspaces are on a telemetry destination's list.

The response of List Telemetry Destination Workspaces (`GET /v1/organizations/telemetry_destinations/{destination_id}/workspaces`) is an object with two top-level fields:

- `data` is an array of `TelemetryDestinationWorkspace` entries for the current page, ordered newest first.
- `next_page` is either a string cursor for the following page or null on the last page.

He changes the parser to loop over `data` and declares `next_page` as nullable in his response type. When it holds a string, he sends it as the `page` query parameter. The parser also accepts an empty `data`, which a destination whose `workspaces.type` is `all` returns.